`anthropic.JSONOutputFormatParam` holds a raw JSON schema in the Claude Go SDK. Its `Schema` field is given a `map[string]any` with keys such as `type`, `properties`, `required` and `additionalProperties`. The value goes in the `Format` field of `anthropic.OutputConfigParam`, which fills `OutputConfig` in the `anthropic.MessageNewParams` passed to `client.Messages.New`. The request then uses structured outputs, so Claude's response follows the schema.

```go
message, _ := client.Messages.New(context.TODO(), anthropic.MessageNewParams{
	Model:     anthropic.ModelClaudeOpus5_6,
	MaxTokens: 1024,
	Messages: []anthropic.MessageParam{
		anthropic.NewUserMessage(anthropic.NewTextBlock("Extract the name: John Smith (john@example.com)")),
	},
	OutputConfig: anthropic.OutputConfigParam{
		Format: anthropic.JSONOutputFormatParam{
			Schema: map[string]any{
				"type":                 "object",
				"properties":           map[string]any{"name": map[string]string{"type": "string"}},
				"required":             []string{"name"},
				"additionalProperties": false,
			},
		},
	},
})
```